**Why every link button click needs a fresh request**

An approval URL in Claude Platform's Linked billing beta can't be saved and reused, because one of its query parameters is good for a single use and lasts only 10 minutes. Your back end therefore repeats the pushed authorization request, the POST that passes approval details to `auth.claude.com`, on every click. The redirect target has this form, with placeholders in uppercase:

```
https://auth.claude.com/oauth/authorize?client_id=YOUR_CLIENT_ID&request_uri=YOUR_REQUEST_URI
```

The short-lived parameter is `request_uri`, taken from the POST's response.